**Keeping one work stream in one place in Claude**

Someone who wants reference documents, standing directions for Claude and all conversations about a single topic gathered together should create a project. That is Claude's name for a workspace that stands on its own, with memory, chat history, a knowledge base and instructions that belong to it. The same feature answers the need to group chats by work area, and on Team and Enterprise plans it gives several colleagues a common context to work from.